An organizer whose event dates, locations and logistics are spread over many email replies can get them structured into a single spreadsheet. The sequence has three steps: finding the confirmation messages in the inbox, reading every reply for the requested details, and placing the results in a tracker. Claude carries out these steps with the Gmail integration enabled, and Claude Academy estimates roughly 15 minutes for this event tracker task.